After accepting the terms, a cloud admin might expect to open the Claude Console and register storage there. For traffic that reaches Claude through a software vendor, such as a customer support tool, the admin shouldn't add cloud resources in the Console. The right step is to ask the vendor for instructions on the company's bucket and key, because the vendor is the party that connects them and enables the feature in its product. This is how Anthropic's Enterprise Frontier Safeguards (EFS), currently in beta, is activated on vendor requests.